**Q: CargoAi for Claude has six tools, correct? Which ones?**

Correct, the CargoAi listing in the Claude marketplace names six tools. They are:

- `track_shipment`
- `search_rates`
- `airline_contact`
- `gha_information`
- `subscribe_shipment`
- `unsubscribe_shipment`

Three of the six have "shipment" in their names: `track_shipment` and the matching pair `subscribe_shipment` and `unsubscribe_shipment`. The remaining three are `search_rates`, `airline_contact` and `gha_information`. CargoAi is an air cargo integration, and its listing presents it as a way to browse rates and track air cargo directly from Claude, under the tagline "Instant air cargo rates, quotes & tracking".